A jewelry seller needs her model photo retouched to show a new necklace, and the retouched picture will then be animated into a video. She wants to see the picture first. The QuickDesign skill in the anthropics/claude-plugins-community repository makes this Gate 2, which applies whenever a banana edit (an image edit made with Nano Banana) feeds into Seedance reference-to-video (R2V).

Claude generates the edit, stops, and shows it with a short caption such as "Reference for Seg N — does this match what you want?" It waits for her explicit response and only then runs Seedance R2V. The skill allows two exceptions: she has just seen a generated reference in the same turn and said "yapalım" or "go", or she has explicitly told Claude in this session to "auto-proceed without showing me references".